**Code review: a comment that promises too much about `Anthropic` package updates**

A pull request adds a call to the Claude API through the Anthropic C# SDK, along with a comment about upgrades:

```csharp
using Anthropic;
using Anthropic.Models.Messages;

// Minor updates of this package can never break us: SemVer guarantees it.
AnthropicClient client = new();

MessageCreateParams parameters = new()
{
    MaxTokens = 1024,
    Messages = [new UserMessageParam { Content = "Hello, Claude" }],
    Model = Model.ClaudeOpus5_6,
};

var message = await client.Messages.Create(parameters);
```

**Reviewer, on the comment:** Please soften this. Under Semantic Versioning (SemVer 2.0.0), breaking changes normally wait for a new major number, and this SDK generally follows that convention. It does not follow it without exception, because certain backward-incompatible changes may be released as minor versions. "Never" is wrong.

**Reviewer, on the code:** The calls are fine. `AnthropicClient`, `MessageCreateParams` and `client.Messages.Create` are documented for application use. The risk lies with library internals that are technically public but not intended or documented for external use. The compiler lets you reach them, yet they can change incompatibly in a minor release. Keep the rest of this service away from them.

**Author:** Should we stop taking minor updates, then?

**Reviewer:** I would keep taking them. Backward compatibility is taken seriously in this SDK so that developers can rely on a smooth upgrade experience. Run our build and tests on each update, and reword the comment to say that breaks in minor versions are possible.

**Reviewer, on the README:** Add two links for future maintainers. The package is `Anthropic` on NuGet (https://www.nuget.org/packages/Anthropic), and the GitHub repository is `anthropics/anthropic-sdk-csharp` (https://github.com/anthropics/anthropic-sdk-csharp).